**I haven't used cron much. My deployment's schedule in Terraform shows "0 9 * * 1-5". How do I read that?**

It means weekdays at 9am. The value comes from `items.schedule.cron.expression` in the Anthropic Terraform provider's `anthropic_beta_deployments` data source, and it is a 5-field POSIX cron expression. The fields run in this order: minute, hour, day-of-month, month, day-of-week. In your example the minute is 0, the hour is 9, and the day-of-week is the range 1-5. Day-of-week accepts 0-7, where 0 and 7 both mean Sunday, so 1-5 covers Monday through Friday.